**Q: My teammates want to try the Chat SDK × Managed Agents research demo. Each visitor gets a separate identity by default, so I can just open the port, right?**

No. The demo's `getUser` function in `src/bot.ts`, which resolves who is making a request, accepts everyone as the same `local` user. The quickstart's `skill.md` describes that as "exactly right on `localhost` and exactly wrong anywhere else". Anyone who can reach the port can run research turns on your bill, list your Managed Agents sessions, and replay their transcripts. That is why `src/main.ts` binds to loopback (`127.0.0.1`) by default. Before exposing the quickstart, replace `getUser` with a real session lookup and scope the session routes to the resolved user.